**How to set up and debug Claude Code sessions that run away from your terminal**

These steps use features from Claude Code 2.1.311 (October 26, 2026) and 2.1.312 (October 27, 2026).

1. **Write the setup script.** Open the cloud environment settings and find the setup script box. Release 2.1.312 gave it a Bash editor with colors, line numbers and a Copy button, which makes a long script easier to read and to move elsewhere.

2. **Choose the model and effort for a routine.** Create or edit a routine that runs in the cloud and open the model picker. An effort level was added to that picker in 2.1.312, so the model and its effort are chosen in one place.

3. **Read WebFetch failures closely.** A cloud session has a set of allowed network domains. Release 2.1.312 improved the WebFetch error for a host that does not resolve: it explains that the host is possibly outside those allowed domains, so Claude names the host to allow. The wording is "possibly", so treat the allowed domains as the first thing to check rather than the certain cause.

4. **Keep idle sessions on a self-hosted runner.** A session can go idle while processes that it started are still working on the host. Release 2.1.311 added two options to `self-hosted-runner` for this case, `--hold-idle-file` and `--max-hold-min`. They keep an idle session while your host reports processes that the session left running.

If one of the `self-hosted-runner` options is missing, check the installed version:

```bash
claude --version
```